Three Claude Managed Agents endpoints, `/v1/agents`, `/v1/sessions` and `/v1/environments`, come under the data handling terms given for memory stores, the beta feature for memory that survives across sessions. Under those terms the endpoints are not eligible for HIPAA. They are also not eligible for zero data retention (ZDR), with one exception for self-hosted Managed Agents under Legacy ZDR.